**Two switches enable browser sign-in for Claude Code**

Developers whose organization connection uses the Entra broker can sign in to Claude Code through a browser once an administrator enables two switches in order and clicks **Save changes**. Both are under **Organization settings > Products > Claude Code**. If the second one isn't visible, the first is still off. The first is **Allow sign-in from Claude Code in terminals and IDEs**, and the second is **Allow Claude Code to sign in with the browser instead of the Entra broker**.